**We lost a CA for our Claude Enterprise MCP tunnel and never wrote down its fingerprint. Now a token has leaked. Can the lost CA explain an unmatched certificate?**

It can account for one certificate, and only if all three conditions hold:

- A case for listing an old or new certificate authority (CA) applies, such as a failed or unfinished replacement, a lost CA, or a return to the old CA.
- A running proxy might still serve that CA.
- You have no record of its fingerprint.

When all three are true, the Owner revokes no certificate on the tunnel, contacts your Anthropic account team, and still checks the tokens. A certificate that no cluster or host uses and no Owner recognizes still leads to the compromised MCP tunnel procedure.